A training coordinator at a manufacturing company wants to invite the heaviest users of a report-formatting skill to lead a workshop. The data she received says how many different people used the skill, but not which ones.

Get Skill Usage (`GET /v1/organizations/analytics/skills`) can break usage out per member for organizations on a Claude Enterprise plan, using an API key with the `read:analytics` scope. The `user_id` field is present only when the request grouped by `user_id`, which explains its absence from her file. The developer supporting her adds the grouping:

```
GET /v1/organizations/analytics/skills?group_by[]=user_id
```

Each row then includes a tagged user identifier such as `user_...`. The same tagged value can be passed back as `filter[]=user_id:{id}` to scope a later request to one person. Grouped rows paginate through `next_page`, like ungrouped ones.